**Q: We're on Claude Enterprise, and our people use chats, Cowork, and Claude Code. Is there one screen where IT can see whether our setup matches what Anthropic suggests?**

Yes, that screen is the security center, a page in Organization settings for Claude Enterprise. It compares your organization's Claude settings with Anthropic's recommended configuration across chats, Claude Cowork, and Claude Code, so your security and IT teams can review everything in one place. The page is built for the people who own the organization's Claude configuration: Claude Owners, plus the IT and security teams who review how Claude is set up. Treat its results as guidance rather than a guarantee, because the page isn't a security certification.